**Q: Is there any way to get my organization's Claude rate limits from code, or do I have to look them up in the Console every time?**

Yes, use the Rate Limits API, which is part of the Claude Admin API. It gives programmatic access to the rate limits configured for your organization and for its workspaces. The values match what you see on the Rate limits page in the Claude Console, so a script and a person checking the Console get the same information.

The API also writes in one area: you can use it to set a workspace's rate limits and to clear them again. Organization-level limits are read from `/v1/organizations/rate_limits`, and calls need Admin API credentials.